**Pair diff vs. replay probe: which one do I use when?**

They answer different questions in a Claude API preserved-thinking migration (Opus 5.5 and later, Sonnet 5.5 and later, and the other models that check thinking signatures). The pair diff is the output of `prefix_diff.py` on the first-break pair, the two requests where a conversation's thinking first broke. It judges one fix: the fix is right when its own attribution line, for example `messages[2] (user) content[1] (text) removed`, no longer appears. The replay probe re-sends conversations and counts dropped thinking blocks, which is the end-to-end result. Save it until every line on that pair is gone, since the drop count cannot move while any edit remains there.